**Are Agent Skills just a Claude API thing? We also run workloads on a cloud platform and use other Claude products.**

They reach further than the API. Agent Skills, the packages of instructions and resources that Claude loads on demand, are available across Claude's agent products: the Claude API, Claude Code, claude.ai and Claude Managed Agents. Setup varies by product. The Messages API uses `container.skills` with the code execution tool, while Managed Agents uses the agent's `skills` array or a GitHub repository mounted on the session.

On cloud platforms that offer Skills, the Claude API details carry over, with exceptions in how custom Skills are shared and in each platform's availability. Microsoft Foundry, for instance, supports Skills only on Hosted on Anthropic deployments and lacks the skill version download endpoint.